**When `agent.custom_tool_use` events carry `evaluated_permission`**

`agent.custom_tool_use` is the event for a custom tool call in Claude Managed Agents on Amazon Bedrock (beta). Whether it includes `evaluated_permission` (`evaluatedPermission` in Java and PHP, `EvaluatedPermission` in C# and Go) depends on how the agent is configured. If none of the custom tools has a `permission_policy`, the events have no such field. Set a `permission_policy` on at least one custom tool; the Java and PHP name is `permissionPolicy`, and the C# and Go name is `PermissionPolicy`.